**Code review: a first driver for the beta browser toolset (Anthropic Python SDK)**

The submitted excerpt, from a driver for `browser_toolset_20260801`, has several defects:

```py
class MyBrowser(BetaAbstractBrowserToolset20260801):
    def __init__(self, backend, **options):
        super().__init__(**options)
        self.backend = backend

    def navigate(self, context: BetaToolsetCallContext, input: BetaBrowserNavigateInput) -> BetaBrowserNavigateResult:
        try:
            page = self.backend.goto(input.url, input.tab_id)
        except Exception as exc:
            raise ToolError(str(exc))  # defect
        return BetaBrowserNavigateResult(url=page.url, status=page.status, title=page.title)

    def close(self) -> None:
        self.backend.close()  # defect: wrong order
        super().close()
```

**Approved.** The base class, the forwarded options and the `navigate` signature are right. Members that the class doesn't override go to the API as `enabled: false`. Check each override against the docstring of its `BetaBrowser<Member>Input`, which defines the contract.

**Address handling.** `input.url` is the model's raw text, or one of the words `back`, `forward` and `reload`, and nothing shown here interprets it. Read it exactly as your `url_policy` (your check on each `navigate` address) reads it. Prefix `https://` when the scheme is missing, and refuse schemes you don't intend to open, including `javascript:`, `view-source:`, `data:` and `file:`.

**Error text.** Replace `str(exc)` with a fixed phrase. The model reads the text of a `ToolError`, or of any other exception from a member, without redaction, and the run continues, so paths and URLs would reach it. The same rule covers `download_failed.error`. A `ToolsetUsageError` behaves differently: it marks a mistake in your code or options, propagates and stops the run.

**Shutdown.** Swap the two lines in `close()`. `super().close()` waits for in-flight calls and must finish before the backend closes.

**Before adding `wait` or `hold_key`.** The SDK validates the types in `input` and leaves values unchecked. Raise `ToolError` when `duration` exceeds what the driver supports.